**A government employee looking for the sign-up page**

Renee has just heard that her agency is adopting Claude. She opens claude.ai, sees the registration prompt, and wonders whether to sign up with her work email. Down the hall, the IT lead is asking a related question: how to manage who gets access and how usage is allotted.

Both questions point to Claude for Government. It lets an agency set up and manage Claude, with tenant, organization, seat, and credit administration, which is what the IT lead needs. For Renee the answer is simpler. Claude for Government access is set up by the agency's administrators, so she does not need to create an account. The usual claude.ai registration, with Continue with Google or an email address, is not a step she has to take for agency access.